**Which AWS actions in-app sign-in users need to run Claude**

An administrator building an IAM Identity Center permission set for users of Claude Desktop on 3P, the app's third-party inference deployment, picks actions by service. Running Claude on Claude Platform on AWS calls for `aws-external-anthropic:CreateInference` along with `sts:GetWebIdentityToken` and `sts:TagGetWebIdentityToken`. Running Claude on Bedrock calls for `bedrock:InvokeModel*`. The permission set that holds these actions is the one named in the **AWS SSO role name** setting, whose key is `inferenceBedrockSsoRoleName`.